Reading a child organization's Connector Request Blocks from a key created in another organization is possible in the beta Connectors API for Claude Enterprise. The key must have `read:org_audit` or `read:compliance_org_data` and must have been created for all of the parent organization's linked organizations. On List Connector Request Blocks, the child is named in `organization_id`, by UUID or by `org_`-prefixed ID. Expect 400 when the value fits neither format, and 404 when the target lacks the Connectors API or is not a child of the key's parent.